A person who pays for Claude Max, Ultra, or Team through iOS or Android is eligible for Claude Platform credit, just as a web subscriber is, but has to open claude.ai in a web browser to claim it. Neither claiming nor spending it calls for a card on Claude Platform. The benefit in question is the monthly API credit that these plans include.